**`--add-dir` and its Claude Desktop equivalent**

The Claude Code CLI flag `--add-dir` has two counterparts in the Code tab of Claude Desktop, and the session type decides which one applies. In local sessions and SSH sessions, the equivalent is adding folders to the session. In a cloud session, the equivalent is selecting several repositories.